An engineering manager, Sofia, finds a Claude key that nobody on her team remembers making. She has been asking around in chat to learn where it came from, with no luck so far.

The Retrieve API Key endpoint in Anthropic's Admin API offers a more direct route. With an Admin API key, she calls `GET /v1/organizations/api_keys/{api_key_id}` using the mystery key's ID and reads `created_by` in the returned `APIKey` object. In the endpoint's example response, `created_by` is an object with two members, an `id` and a `type`:

```json
{
  "created_by": {
    "id": "user_01WxYzAbCdEfGhJkMnPqRsTu",
    "type": "user"
  }
}
```

Because the field is nested, a script reads `created_by.id` for the identifier and `created_by.type` for its kind, which is `user` in this example. The example object carries an ID and no display name.